**Suppose the external ID for our Enterprise Frontier Safeguards bucket leaks. Could whoever has it assume the roles?**

The external ID alone is not enough. In the CloudFormation template for a customer-held Amazon S3 bucket with Enterprise Frontier Safeguards (EFS), the ingest, read, maintenance, media-erasure and verify roles each carry a trust statement named `AnthropicRolesAssumeWithExternalIdAndPurpose`. It permits `sts:AssumeRole` only when all four of these checks pass at once:

1. The caller's ARN fits `arn:aws:iam::804820989669:role/anthropic-storage-broker-*`.
2. `aws:PrincipalOrgID` equals Anthropic's AWS organization ID.
3. `sts:ExternalId` equals the value for your stack.
4. `sts:SourceIdentity` names a purpose that this particular role accepts, such as `anthropic-efs-read` for the read role.

A caller with the correct external ID who is not one of those broker roles in Anthropic's organization does not satisfy the statement.